**I'm adding error handling around the Claude API call that denies a spend limit increase request. Are there any endpoint-specific error codes, and where in the response do I find them?**

The Deny Spend Limit Increase Request endpoint, `POST /v1/organizations/spend_limit_increase_requests/{spend_limit_increase_request_id}/deny`, can return the error code `sandbox_egress_restricted` with HTTP status 403. The code is the value of `error.details.error_code` in the response body, so on a 403 read that nested field and compare it with `sandbox_egress_restricted`.

That isn't the only failure to plan for. The endpoint can also return the general HTTP errors that any Claude API method can return. In addition, trying to deny a request whose status is already `approved` returns HTTP 400.